One spot fails at runtime and another only in static analysis when PHP code passes roles as enum cases to the Claude API SDK for API version `2026-10-21`. A message array with an enum case as its `'role'` keeps working, though PHPStan now reports it, and writing the string resolves the report. To switch a message to a different role, construct the class for that role. The runtime failure is a `TypeError` from `withRole()`, which takes a string and rejects a `Role` case.